**Q: I need a quick Python printout matching each Claude Tag channel ID to its Slack channel ID for one workspace. Shortest way?**

List the workspace's channels and print both IDs. The Claude Tag API is in beta for Claude Enterprise organizations only, and this call needs an Enterprise Admin API key with `read:claude_tag` in `ANTHROPIC_API_KEY`.

```python
import anthropic

client = anthropic.Anthropic()

channels = client.beta.organization.claude_tag.slack_channels.list(
    slack_workspace_id="T01ABCD2EFG"
)

# Automatically fetches more pages as needed.
for channel in channels:
    print(f"{channel.id}: {channel.slack.channel_id}")
```

Pass Slack's own workspace ID as `slack_workspace_id`. It starts with `T`, or `E` for an Enterprise Grid, and an `slws_` ID there returns `400`. `channel.id` is the `slch_` ID that this API issues, and `channel.slack.channel_id` is Slack's. No cursor handling is needed, since the loop fetches further pages automatically.